A common question about very large Claude projects is whether answers become slower or less accurate as the files pile up. On paid plans (Pro, Max, Ultra, Team, and Enterprise), Claude keeps accuracy in line with in-context processing and keeps replies fast through optimized retrieval. The mode responsible for this is retrieval augmented generation, or RAG for projects, which Claude switches to as project knowledge nears the context window limit.